**Q: When Claude Code runs on one of our developers' laptops, is it boxed in somehow, or can it touch everything on the machine?**

By default, programs that Claude Code starts on a developer's computer can reach the same files and services that the developer can. Three kinds of programs fall under that rule:

* Shell commands that Claude runs
* Hooks and local MCP servers, including those a plugin brings along
* Programs started by a mod

If a developer can open a folder or connect to an internal service, assume these programs can too. An administrator preparing computers for a HIPAA-ready organization on Claude Enterprise can narrow this through managed settings, which can limit what runs and which hosts shell commands connect to.